**Odd one: my agent answered a follow-up using a supplier's minimum order size, but my logs show no supplier lookup in that turn. Where did the number come from?**

Most likely from an earlier turn. When a Claude API agent resends its full `messages` history, previous `tool_result` blocks are part of what Claude reads, so it can use them instead of calling the tool again.

Anthropic's inventory example, which runs `claude-opus-5-6` with adaptive thinking, illustrates this. The first question, about product MUG-7, leads to a lookup of supplier SUP-2 (4-week lead time, 200-unit minimum). The follow-up asks whether MUG-9 can share an order. Claude fetches only the MUG-9 record and takes the 200-unit minimum from the SUP-2 result already in the history. Check your earlier tool results for the figure.